The reliable knowledge cutoff of Claude Fable 5.1 is June 2026. That term means the date through which a model's knowledge is most extensive and reliable. Its training data cutoff, a separate entry in the model's specifications, is also June 2026. Both dates fall before the model's release on September 1, 2026, so a developer should not treat the release date as the point where Claude Fable 5.1's knowledge ends.